**Telling MCP sampling stop values from Anthropic API stop values**

Spelling shows where a stop value comes from. `"endTurn"`, `"stopSequence"`, `"toolUse"` and `"maxToken"` (singular) are the camelCase names that SEP-1577 (created 2025-09-30; Final, a historical record of the design) set for Model Context Protocol (MCP) sampling, where any other string is permitted too. `"end_turn"`, `"stop_sequence"`, `"tool_use"` and `"max_tokens"` (plural) are Anthropic API values, and the proposal listed `"pause_turn"` and `"refusal"` with them, two values that have no named entry in its MCP enum. The MCP field is `stopReason` on `CreateMessageResult`; the Anthropic field is `stop_reason`.